**Is there a short checklist I can run through before I spend hours debugging my Zoom meeting embed on Windows?**

Yes. The Zoom plugin, a partner-built Claude plugin in Anthropic's knowledge-work-plugins repository on GitHub, includes a document titled "Meeting SDK Windows 5-Minute Preflight Runbook". It lives at `partner-built/zoom-plugin/skills/meeting-sdk/windows/RUNBOOK.md`, and its opening instruction is "Use this before deep debugging." The runbook walks through the integration surface, the required credentials, the lifecycle order, event and state handling, and cleanup and upgrade posture. After those checks it offers quick probes, a fast decision tree that maps symptoms to likely causes, and pointers to official and raw documentation for the Zoom Meeting SDK on Windows.